`ant: command not found` is as far as a developer gets when trying to sign in for his bakery-ordering agent. He works on a Mac by day and an Ubuntu desktop at home, and neither has Anthropic's command-line tool yet.

The `ant` CLI is the recommended way to sign in for local development with Claude Managed Agents (beta) on the Claude API. One curl command installs it on macOS, Linux, or Windows Subsystem for Linux (WSL), so it covers both of his machines:

```bash
curl -fsSL https://platform.claude.com/install/ant.sh | sh
```

On the Mac, Homebrew is a second option:

```bash
brew install anthropics/tap/ant
```

A third route is `go install`, which builds from source and requires Go 1.26.11 or later. Once the CLI is installed, he signs in with `ant auth login`.